`OutputConfig.Format` is where structured outputs are set in the Anthropic C# SDK: `Format` is a property nested under the request's `OutputConfig`. It is the replacement for assistant prefill, meaning an `AssistantMessageParam` at the end of the input, on models that answer prefill with a 400. Those models are Fable 5/5.1/5.2, Mythos 5/5.1/5.2, Opus 4.6+, Sonnet 4.6+ and Claude Haiku 5.5.